**Q: I'm used to passing keyword arguments when I call Claude from other languages. What does the equivalent call take in Go, and what comes back?**

In the Claude API Go SDK, the method is `client.Messages.New`, and it has two arguments. The first is a context, for example `context.Background()`. The second is an `anthropic.MessageNewParams` struct that describes the request. You get two return values: the response and an error.

A basic request fills in three struct fields. `Model` names the model, `MaxTokens` sets the token limit, and `Messages` holds the conversation.

```go
client := anthropic.NewClient()

response, err := client.Messages.New(context.Background(), anthropic.MessageNewParams{
    Model:     "claude-opus-5-6",
    MaxTokens: 16000,
    Messages: []anthropic.MessageParam{
        anthropic.NewUserMessage(anthropic.NewTextBlock("Suggest a name for a sailboat.")),
    },
})
```